**Q: Does the Zoom web SDK have something to keep the device awake during a meeting, and which browsers does it need?**

It does. The feature is called Stay Awake, it belongs to the Component View of the Zoom Meeting SDK for Web, and it is built on the browser's WakeLock API. It needs Chrome 116+, Edge 90+ or Safari 16.4+.

The feature matrix in the Zoom plugin's browser support reference (anthropics/knowledge-work-plugins) marks Stay Awake as unsupported on Firefox, iOS/iPadOS and Android. To check whether the browser exposes WakeLock, the reference uses this test:

```javascript
const hasWakeLock = 'wakeLock' in navigator;
```